If creating a Claude Managed Agents session returns a 400 listing blocked hosts, check whether the agent declares MCP servers that the environment's `limited` network policy has not permitted. Two repairs work. A single server at `mcp.example.com` can be allowed by domain, and each additional server domain needs its own entry:

```json
{ "networking": { "type": "limited", "allowed_hosts": ["mcp.example.com"] } }
```

To permit all of the agent's configured MCP endpoints without listing them, set `allow_mcp_servers` to `true`; its default is `false`.